**Q: My business partner says that once we hook our books up to Claude's Small Business plugin, Anthropic uses our numbers to train Claude. Is she right?**

She's mistaken on that. Anthropic doesn't train Claude on the business data you use with the Small Business plugin, which works across tools such as your accounting, payments, CRM and email. The permissions you've set in those tools continue to apply as well, so Claude reads only what your account in each one can read. For the full policy, you and your partner can go to Anthropic's Trust Center.